**Q: I figured every Claude Code prompt waits for me forever in Remote Control. But I ignored a Fable usage-credits prompt, and the turn ended with nothing sent. Is that a bug?**

That's expected behavior. In Remote Control, where you drive a local Claude Code session from mobile or web, forwarded permission prompts and `AskUserQuestion` questions do wait for your answer. The Fable usage-credits consent prompt is different: left unanswered, it can close at the `dialogExpiry` deadline, and Claude Code then ends the turn without sending the request.

`dialogExpiry` is the setting that controls when expiring forwarded dialogs close. You can set it to adjust or disable the deadline on Claude Code v2.1.224 or later.